An engineer building a real-estate listing checker on `claude-sonnet-5-5` is writing the code that connects Claude to his own browser. He has started drafting hand-made classes to describe the arguments of each browser action, and he isn't sure they match what will arrive.

He doesn't need them. In the beta browser toolset of Anthropic's Python and TypeScript SDKs, a driver subclasses `BetaAbstractBrowserToolset20260801`, and each member (one browser action, such as `navigate`) receives two things: the call context, and the member's input as a typed object. For `navigate`, that object is a `BetaBrowserNavigateInput`.

The input types ship with the SDK. In Python they come from `anthropic.types.beta`:

```python
from anthropic.types.beta import BetaBrowserNavigateInput
```

In TypeScript they come from `@anthropic-ai/sdk/resources/beta`:

```typescript
import type { BetaBrowserNavigateInput } from "@anthropic-ai/sdk/resources/beta";
```